An in-house lawyer has asked an AI assistant to revise a long supplier contract. The edits are spread over many pages, and she needs to check each one and question a few before she keeps them.

Anthropic redesigned redlining in Claude for Word, its add-in for Microsoft Word, for this kind of work. Redlining means marking edits as tracked changes that a reviewer can keep or discard. Announcing the redesign on December 16, 2026, Anthropic said it wanted to make Claude's edits easier to follow, especially for legal teams working on contracts.

Two things changed. Claude's tracked changes are listed in one place, where the lawyer can accept or reject them. An expanded sidebar also shows the edits next to her chat with Claude, so she can ask about a reworded clause while looking at it.